Bias mitigation is a success criterion that measures Claude's fairness in routing support tickets across different customer demographics. It calls for regular audits of routing decisions to look for potential biases. The benchmark is consistent routing accuracy across all customer groups, within 2–3 percent, where routing accuracy is how often a ticket reaches the appropriate team or individual on the first try.